The `evaluated_at` field is a top-level string in the response of the Security posture results endpoint, part of the Compliance API on Claude Platform. It holds an RFC 3339 timestamp in UTC and records the time at which every control in the response was evaluated. The endpoint evaluates an organization's security controls when the request arrives and returns an entry for most of them, so this one timestamp applies to the whole `controls` array.

```json
"evaluated_at": "2027-02-09T09:00:02.417305Z"
```